**Glossary: the vocabulary of customer-managed encryption keys in the Claude Platform Admin API**

**CMEK.** Short for customer-managed encryption key. On Claude Platform, the key begins life outside Anthropic: you create it in your own key service and then add it through the Admin API.

**Key service.** The system that holds the key. Claude Platform accepts three, and the `type` value inside `provider_config` says which one applies: `"aws"` for AWS KMS, `"gcp"` for Google Cloud KMS and `"azure"` for Azure Key Vault.

**External key.** The object returned by `client.organization.external_keys.create(...)` in the Python SDK. Creating one is the same operation as pressing **Add key** in the Claude Console. The response has this shape:

```json
{
  "type": "external_key",
  "id": "ekey_<id>",
  "display_name": "<friendly-name>"
}
```

**External key ID.** The `id` in that response, read in Python as `external_key.id`. Save it, because both validating the key and attaching it to a workspace require it.

**`key_name`.** A `provider_config` field with two meanings. Under `"type": "gcp"` it carries the full resource name, `projects/<your-project-id>/locations/<region>/keyRings/<your-keyring-name>/cryptoKeys/<your-key-name>`. Under `"type": "azure"` it carries the key name alone.

**Validation.** The check run by `client.organization.external_keys.validate("ekey_<id>")`, which matches **Verify** in the Claude Console.

**`status` and `error`.** The two validation fields that report the result, available in Python as `validation.status` and `validation.error`. A `status` of `success` together with a null `error` means the key passed. When `status` is `failure`, `error` gives the reason.